Claude Tag, Claude Design and Claude Science are all outside Anthropic's Business Associate Agreement (BAA), but their availability differs while the HIPAA configuration is applied to Claude Code (local mode) and Cowork (local mode) on Claude Enterprise. Claude Tag, which works in Slack, is not available. Claude Design (claude.ai/design) and Claude Science, which is in beta, are off until an Owner turns them on in Organization settings, and turning them on does not add BAA coverage.